# Five mistaken beliefs about unused CAs on MCP tunnels

These corrections concern certificate authorities (CAs) on a Claude Enterprise MCP tunnel, which an Owner (Owner or Primary Owner) sees under **Certificates** on the tunnel's page. Research preview tunnels are covered only from release 3.0.0.

**"The fingerprint command shows everything in use."** A proxy can use an old CA that the command never prints. If a CA replacement failed or isn't finished, or a CA was lost, and any proxy might still serve the old server certificate, add the old fingerprint from your records to your list of CAs in use. Proxies on added hosts count.

**"We went back to the old CA, so the new one can go."** A proxy, on the first host or an added one, might still serve a certificate from the new CA. List the new CA's fingerprint as in use, or finish going back to the old CA on each host first.

**"A wrong revocation shows up gradually."** Requests fail immediately on any install that still uses the CA. They recover only when an Owner adds it again or you replace it.

**"When we need room, something has to be revoked."** If each non-revoked CA is on your list, revoke nothing. Make room by removing a cluster or host whose CA no other install shares. Contact your Anthropic account team if none fits or the tunnel has one install.

**"Revoking a mystery CA closes the matter."** When nobody can account for a CA, also respond to the tunnel as compromised, even if the Owner revoked that CA. One entry for a CA that an install lost is accounted for, unless its key could be exposed.